**Q: Process Street plus Claude: what can it actually do?**

The Process Street listing on the Claude marketplace names six things you can do with the integration. Three of them read information: retrieving workflow details, inspecting run history and checking task status. The other three make changes: updating form fields, triggering new runs and completing tasks. In the listing's own words, "You can retrieve workflow details, inspect run history, check task status, update form fields, trigger new runs, and complete tasks." A person could therefore use the Process Street integration to check the status of a task and also to complete that task.